**I changed a role five minutes ago and my teammate still sees the old features. Did the edit fail?**

Probably not. On Claude Enterprise plans, changes to a custom role may need up to 15 minutes to take effect, and members may have to refresh their browser to see them. To confirm the edit was made, go to Organization settings > Roles and click the role. From there you can update its name, groups, capabilities, permissions, connectors, or models, and you finish by clicking "Save role." Keep in mind that an edit reaches every member in the groups assigned to that role, not just one person. Also check that your teammate's role is set to "Custom," since custom roles affect only those members.